The Wispr Flow integration gives Claude access to a user's action items and scratchpad notes. For tasks, the Claude marketplace listing says Claude can create, update and search action items "so follow-ups never slip." For notes, it says Claude can search and reference scratchpad notes alongside the user's meeting history. The listing labels these capabilities "Capture and track tasks" and "Work across your notes."